An engineer named Aisha is building an internal inventory tool. A colleague suggests skipping the login checks for anyone connecting from the office network, since those people are already inside the building.

The Zero Trust principle "never trust and always verify" rules that shortcut out. Anthropic's guide on Zero Trust for AI agents defines it this way: every access request undergoes authentication and authorization regardless of origin. A request from inside the corporate network receives the same scrutiny as one from an external IP address.

The reasoning follows from Zero Trust replacing perimeter-based security, whose limits, the guide says, were exposed by high-profile breaches. For Aisha's tool, a request from a desk in the office goes through both authentication and authorization, exactly as a request from an outside address does.